Code that sends a thinking budget to the Messages API on the Claude API is using a deprecated option if its model is Claude Sonnet 4.6 or Claude Opus 4.6. Those two models carry the deprecated mark, whereas Claude Opus 4.5, Claude Haiku 4.5 and Claude Mythos Preview are marked available. The option is extended thinking, recognizable by the `budget_tokens` field alongside a thinking type of `"enabled"`.